**I'm new to the Claude Agent SDK in Python. How do I stop Claude from writing or editing files under `/system/`? Do I raise an exception somewhere?**

You return a value. In the async permission handler that you register through `ClaudeAgentOptions(can_use_tool=...)`, check the tool name and the file path, and return a `PermissionResultDeny` when the call should be blocked:

```python
from claude_agent_sdk import ClaudeAgentOptions
from claude_agent_sdk.types import PermissionResultAllow, PermissionResultDeny


async def guard(tool_name, input_data, context):
    if tool_name in ["Write", "Edit"] and input_data.get("file_path", "").startswith("/system/"):
        return PermissionResultDeny(
            message="System directory write not allowed", interrupt=True
        )
    return PermissionResultAllow(updated_input=input_data)


options = ClaudeAgentOptions(can_use_tool=guard)
```

The denial here sets a `message` giving the reason, along with `interrupt=True`. Don't put `Write` or `Edit` in `allowed_tools` as well: an allow rule would approve those calls before `guard` runs.